A facilities coordinator is opening a new floor for his company. He has to add the bookable spaces, upload the layout of the floor, give certain people permanent desks and let staff mark that they have arrived. His developer had planned on Zoom's `workspace:write` permission, but its list covers only reservations and workspace settings.

According to the classic OAuth scopes reference in the partner-built Zoom plugin (anthropics/knowledge-work-plugins), the wider permission is `workspace:write:admin`, which edits workspace reservation information for the account. It lists the same reservation and settings APIs and adds these:

- creating, updating and deleting workspaces
- creating, editing and deleting workspace assets
- adding, updating or deleting a floor map
- setting and deleting desk assignments
- setting a Workspace Calendar Free/Busy Event
- checking in or out of a reservation

Everything the coordinator needs falls under `workspace:write:admin`.